Forty people in a marketing department want Claude connected to their tools, and none of them has ever opened a terminal. Dana, the help desk technician, pictures herself walking from desk to desk installing runtimes and fixing version conflicts, then asking someone for a cloud server.

Desktop extensions spare her that work. They are installable packages that run Model Context Protocol (MCP) servers, which connect Claude to tools and data, locally on each person's machine. Installation takes one click through Claude Desktop, and there are no dependencies to manage. A built-in Node.js runtime is included, so Dana does not have to put Node.js on each computer first. There is also no cloud infrastructure to provision. Her rollout instructions can be short: open Claude Desktop and install the extension.